**Q: Logo specs for a Linked billing app? And where does the homepage go?**

For an OAuth app used with Linked billing (the Claude API beta in which customers pay through their own Claude organization), open the app's **Appearance** tab in the Claude Console, type your homepage, and click **Save changes**.

The logo must meet these limits:

- Format: PNG or JPEG
- Shape: square
- Dimensions: from 256 to 2,048 pixels per side
- File size: 2 MB at most

An uploaded logo is saved immediately. If you haven't provided one, customers are shown your app's initials instead.